Family histories on a PHP genealogy site are drafted by Claude from record lookups, and long lineages break off before the last generation. With the beta tool runner in the PHP SDK for the Claude API, which loops over tool calls for you, the fix is to detect the cut-off and resend the turn with more room.

```php
use Anthropic\Beta\Messages\BetaStopReason;

$maxTokenCeiling = 8192;

foreach ($runner as $message) {
    if ($message->stopReason === BetaStopReason::MAX_TOKENS->value) {
        $current = $runner->getParams()['maxTokens'];
        if ($current >= $maxTokenCeiling) {
            break;
        }
        $doubled = min($current * 2, $maxTokenCeiling);
        $runner->setMessagesParams(['maxTokens' => $doubled]);
    }
}
```

The stop reason reveals that the output limit was hit. Because `setMessagesParams()` inside the loop suppresses the automatic append, the truncated history is thrown away and the next iteration retries with the doubled budget. The 8192 ceiling is an example value; once `maxTokens` reaches it, the loop breaks and accepts the truncated text.